The platform engineer at a fintech startup wants his colleagues to see one more choice when they open Claude Code's model menu, with a readable label and a line explaining what it is for.

Claude Code 2.1.78 added an environment variable for this. `ANTHROPIC_CUSTOM_MODEL_OPTION` adds a custom entry to the `/model` picker. Two optional variables, formed by adding the suffixes `_NAME` and `_DESCRIPTION`, control how the entry is displayed:

```
ANTHROPIC_CUSTOM_MODEL_OPTION
ANTHROPIC_CUSTOM_MODEL_OPTION_NAME
ANTHROPIC_CUSTOM_MODEL_OPTION_DESCRIPTION
```

He sets the first variable to create the entry and uses the other two for the label and the explanation. His colleagues then run `/model` and find the custom entry in the picker.